A Messages API request can succeed while Claude Haiku 5.5 never receives reasoning that was included in it. One cause is an account mismatch: the request carried reasoning content from a Claude Haiku 5.5 response that was generated under a different, unlinked account. The Claude API drops that content ahead of the model and lets the call go through. The content in question is the `thinking` block, which for Claude Haiku 5.5 is usable only by the producing account and by accounts linked to it.